**Q: I enabled `allow_package_managers` in my Managed Agents environment, which uses `limited` networking. Shouldn't `web_fetch` be able to read pages on the package registry now?**

No. In a Claude Managed Agents cloud environment with `limited` networking, `allow_package_managers` contributes no hosts to `web_fetch` or `web_search`, and neither does `allow_mcp_servers`. At the environment level, the web tools go by `allowed_hosts`, a rule in place since October 7, 2026.

To let the agent fetch from the registry or see it in search results, put that host in `allowed_hosts`. Doing so has a side effect: any host in that list is opened to the sandbox too, not just to the two web tools. Without the entry, a `web_fetch` call for a URL on that host returns `url_not_allowed` to the agent.